Marco, who administers an events venue's booking software, tells his agent to "click Submit." The page has several buttons that look like they submit something, and the agent presses one that belongs to a different panel.

When the model clicks the wrong element entirely, Anthropic's May 13, 2026 guide "Best practices for computer and browser use with Claude" points to three likely causes: an ambiguous instruction, visually similar elements near the target, or a UI too complex for a single instruction. The guidance covers the Claude 4.6 family (Opus 4.6, Sonnet 4.6, Haiku 4.5) and Opus 4.7.

Marco can write a more specific prompt with positional context; the guide's example is "click the blue Submit button in the bottom-right of the form." He can also break complex interactions into smaller steps and give the model additional context about how the page is laid out.